**Warn users and pick a quiet time before changing Claude's IdP**

Advance notice to users and a low-disruption time slot both belong on the preparation list of an administrator who is about to change how people sign in to a Claude or Claude Console organization. The reason is that users will be signed out temporarily partway through the work. That sign-out is an expected part of switching to a different identity provider (IdP), the procedure for organizations that already have single sign-on (SSO) configured.